**TypeScript per-session entrypoint: `handleItem()`**

`handleItem()` is the TypeScript SDK method on `EnvironmentWorker` that services a single work item that has already been claimed. For Claude Managed Agents (beta) self-hosted sandboxes built as one container per session, it is the entrypoint call. The worker takes an abort signal in its options, and `process.once` handlers for SIGTERM and SIGINT abort the controller behind that signal. Here `client` is the SDK client.

```typescript
const controller = new AbortController();
process.once("SIGTERM", () => controller.abort());
process.once("SIGINT", () => controller.abort());

await new EnvironmentWorker({ client, workdir: "/workspace", signal: controller.signal }).handleItem();
```